At an architecture firm, Hana keeps device profiles small and single-purpose. She has preinstalled Claude Desktop's two SSH programs, the remote server and Claude Code, on the firm's Linux rendering hosts. Her plan is a tiny new profile that contains just one switch telling laptops to use them.

The switch is `sshHostProgramsPreinstalled`, but a one-key profile has side effects. A profile or policy that sets only this key leaves the local configuration in force, yet it changes other behaviors on the device. The way to turn it on is to set `sshHostProgramsPreinstalled` to `true` in the machine-level profile or policy, together with the firm's other Claude Desktop keys. Hana therefore adds it to the profile that carries those keys and delivers it through device management, beginning with one pilot device. She picks a time when no work runs on the hosts, since the change interrupts running sessions.